`org_external_key_created`, `org_external_key_updated`, `org_external_key_deleted` and `org_external_key_validated` are the Claude Compliance API activity types for CMEK (customer-managed encryption key) external key configs. The first three record that a config was created, updated or deleted. The fourth records that a config was validated against the customer's KMS (key management service). `GET /v1/compliance/activities` accepts each name in `activity_types[]`.